**The Browser pane in Claude Desktop SSH sessions**

*Q: In an SSH Code session, the Browser pane forgets my logins and won't load our intranet even when I type the address. Bug?*

It can be intended behavior. Claude Desktop v3.1623.0 (2026-10-20) made a breaking change to the Browser pane in SSH sessions. Sign-ins were made separate for each session, and they last only until you quit the app, so expect to sign in again in another session or after quitting.

Address handling changed as well. Localhost, which here means your own computer, and private-network addresses open only when you type them. Intranet sites at public-looking names no longer open at all, even when typed. If your intranet uses such a name, that rule explains the failure.